A developer for an online chess club's Windows client needs to know when a player has entered a game call, when they have left, when something broke, and when the room asks for a password.

The Zoom Video SDK covers these through the session lifecycle callbacks of `IZoomVideoSDKDelegate`, its event interface, as listed in the Windows reference of the Zoom plugin for Claude (anthropics/knowledge-work-plugins). `onSessionLeave` exists twice: one overload takes no argument and the other carries a reason. The two password callbacks both receive an `IZoomVideoSDKPasswordHandler*`; the first fires when the session requires a password, the second when the password is incorrect.

```cpp
void onSessionJoin() override {}
void onSessionLeave() override {}
void onSessionLeave(ZoomVideoSDKSessionLeaveReason reason) override {}
void onError(ZoomVideoSDKErrors errorCode, int detailErrorCode) override {}
void onSessionNeedPassword(IZoomVideoSDKPasswordHandler* handler) override {}
void onSessionPasswordWrong(IZoomVideoSDKPasswordHandler* handler) override {}
```

She implements both leave overloads, since every delegate method must be present even if empty.